**Safe file defaults for a hosted or containerized browser**

For a browser that keeps its own filesystem, start with uploads off and downloads refused. Turn on `file_upload` only if your driver validates upload paths on the browser's side through a `BetaFilePolicy` of its own, and accept downloads only if the browser's host itself confines them with the download setup. The burden is yours because the Claude SDK has no way to detect a remote browser. The checks that ship with the beta browser toolset look only at the SDK process's filesystem; they are `BetaLocalFilePolicy` in Python and `BetaNodeFilePolicy` in TypeScript.